**Switching output styles mid-session in Claude Code**

An output style in Claude Code, which sets Claude's role, tone, and response format, can be changed while a session is running. Claude uses the newly selected style starting with your next message. Versions of Claude Code before v2.1.251 handled this differently: the new style applied only after you ran `/clear` or started a new session. From v2.1.251 on, neither step is needed for a switch to take effect.